Banned commands are actually denied during a migration only when the kit's `templates/settings.json` has been copied to `.claude/settings.json` in the repo being migrated. That copy is one of four things the Claude Code Migration Kit requires before translation starts. The others are the amended RULEBOOK.md, a finished inventory, and `migration/manifest.tsv`, which pairs source paths with target paths following the naming rules in the rulebook. All four appear as prerequisites at the top of `prompts/04-translation-kickoff.md`.